**Anthropic's outbound IPv4 ranges**

The outbound IPv4 ranges are the fixed addresses from which Anthropic sends requests to your systems. A tool call to your MCP server is one such request. There are two ranges:

```text
160.79.104.0/21
153.61.208.0/20
```

The word "outbound" reflects Anthropic's side of the connection. On your network, requests from these ranges are incoming traffic.